**How to Find a Session with Insight Timer in Claude**

These steps follow what the Claude marketplace listing for Insight Timer says a user can do. Insight Timer is a library of meditation, sleep tracks, breathwork, music, and spiritual talks.

**Step 1: Add Insight Timer.** Open its Claude marketplace page, where it is filed under "Emotional health & sleep", and select "Add to Claude". The link opens in a new tab.

**Step 2: State the need.** A request can describe a situation. The listing offers three examples: winding down before bed, calming pre-meeting nerves, and finding a Yoga Nidra session for tonight. In its words, "Just ask and Claude will surface the right tracks, teachers, or talks."

**Step 3: Narrow the results.** Three refinements are named on the marketplace page. A user can refine by duration, by language, or by voice. Someone with a short gap before a meeting, for instance, could narrow by duration.

**Step 4: Ask for similar content.** When a result fits, no filter has to be named. The user can simply ask for "more like this."

**Step 5: Stay with a teacher.** Teachers are among the things that the listing says Claude will surface, alongside tracks and talks. A user who finds a teacher they love can ask to hear more from that person.